Two data-handling limits come with Claude Managed Agents, which is in beta. HIPAA eligibility is absent, and zero data retention (ZDR) is unavailable unless the deployment is self-hosted Managed Agents under Legacy ZDR. To see where these limits take effect in an integration, look for calls to the three applicable endpoints:

```
/v1/agents
/v1/sessions
/v1/environments
```